**`AssistantMessage` and `ToolUseBlock` in the Claude Agent SDK**

`AssistantMessage` objects, yielded by `query`, contain the tool calls Claude made during a turn. Each call appears as a `ToolUseBlock`, and the final answer text comes later in a `ResultMessage`. Printing every `ToolUseBlock` ahead of the `ResultMessage` text reveals when Claude is using a custom tool and when it is answering from its own knowledge. In Python, inside the message loop:

```python
if isinstance(message, AssistantMessage):
    for block in message.content:
        if isinstance(block, ToolUseBlock):
            print(f"[tool call] {block.name}({block.input})")
elif isinstance(message, ResultMessage) and message.subtype == "success":
    print(message.result)
```